A mobile developer asks Claude about a login problem, but the relevant code lives in files she doesn't have open, and she can't recall their full paths. She remembers only that the names contain "auth."

The Claude Code extension for VS Code lets her add a file or folder to a prompt from a partial name. In the prompt box she types `@` followed by part of the name and selects one of the matches offered. Typing `@auth`, for example, matches both `auth.js` and `AuthService.ts`.

If she would rather browse, there is a second route: she finds the file or folder in VS Code's Explorer, right-clicks it, and selects **Claude Code: Add to Chat**. Both methods work for whole folders as well as single files.